**Glossary: Enterprise Frontier Safeguards on Amazon Bedrock, from the platform's side**

**Enterprise Frontier Safeguards (EFS).** An Anthropic offering that keeps retained prompts and responses in storage the customer controls. The platform setup on Amazon Bedrock applies only to the models that EFS covers.

**Platform.** A company that serves Claude to its own customers through Amazon Bedrock.

**End customer.** One of the platform's own customers.

**User profile.** The thing that tells Anthropic which end customer is which. It lives in the platform's Anthropic organization. Every end customer who uses EFS has a separate profile linked to a separate Bedrock project, which lets Anthropic isolate an issue with one end customer from the rest.

**Bucket and key holder.** The party, either the platform or the end customer, that holds the S3 bucket and KMS key for an eligible end customer. The platform makes this decision customer by customer. The holder's bucket stores the customer's data, and the holder reviews Safety Cases. An end customer who is not eligible has no such choice: Amazon's storage keeps the data and Amazon reviews Safety Cases.

**`anthropic-efs-platform`.** The `--program-identifier` value that a platform applies to. After approval, the platform enrolls its AWS account in it with `--opt-in enabled`.

**`anthropic-efs`.** The identifier for EFS itself. A platform sets it to `--opt-in disabled` for the account.

**`anthropic-edc`.** The identifier for Enterprise Data Controls, also set to `--opt-in disabled` for the account. Disabling these last two programs could end an account's zero data retention as well, so a platform should not use an AWS account that has zero data retention.